**Claude Code hook events that pass plain-text stdout onward**

`UserPromptSubmit`, `UserPromptExpansion`, `SessionStart` and `PostModelSwitch` are the Claude Code hook events where plain-text stdout from a hook exiting 0 is added as context that Claude can see and act on. Stdout that Claude Code failed to parse isn't added. `PreCompact` uses the text differently: the hook's stdout becomes instructions for the compaction summary.

```bash
echo "This project runs tests with npm test."
exit 0
```